Helen teaches an evening computer class at a community library. Her students, mostly retirees, ask whether they should believe what an AI tells them, and she wants a comparison from ordinary life that needs no technical background.

She can borrow one from "Can you trust what AI tells you?", a 5-minute video tutorial on Claude Academy. The tutorial compares trusting an AI to trusting a doctor. You wouldn't question your doctor for recommending that you eat more carrots, but you would probably want a second opinion before surgery. Trust in AI, the tutorial says, works the same way. Helen can play the video in class and then ask her students to sort their own AI questions into two groups: those closer to the carrot advice and those closer to the surgery.